**Sending Claude an image that isn't online**

When an image has no public URL, the Claude API has nowhere to fetch it from, so the image can go in the request itself. Requests are JSON text, which means the file must first be rewritten as text. Base64 encoding does that. The Python below reads the file in `"rb"` mode, then builds an image block whose `source` has the type `"base64"`, the format in `media_type` and the encoded text in `data`:

```python
import base64

with open("vision-example.jpg", "rb") as f:
    image_data = base64.standard_b64encode(f.read()).decode("utf-8")

content = [
    {
        "type": "image",
        "source": {
            "type": "base64",
            "media_type": "image/jpeg",  # the image's format
            "data": image_data,  # the image as base64 text
        },
    },
    {"type": "text", "text": "How many birds are in this picture?"},
]
```